**Advantage Solutions**

Advantage Solutions is a large provider of retail solutions for consumer packaged goods (CPG) brands and retailers across North America. It serves as a link between 4,000 CPG manufacturers and the retailers where their products are sold. The company's 60,000 frontline workers, whom it calls teammates, demo products in stores and restock shelves overnight across more than 90% of US zip codes. These figures come from Anthropic's Claude customer case study on the company.